The MCP Server Evaluation Guide, part of the mcp-builder skill in Anthropic's anthropics/skills repository, defines quality for an MCP server in terms of what an LLM can do with it. By the guide's account, the measure is not how well or how comprehensively the server implements tools. It is how well those implementations, meaning the input/output schemas, the docstrings and descriptions, and the functionality, enable LLMs to answer realistic and difficult questions. The LLMs in this test have no other context and can access only the MCP servers.